A physician in an independent practice finds that messages, new results and outside records for one patient are scattered, and she asks how other doctors gather them. Clinicians who use Elation Health's Clinical Insights, a feature powered by Claude Haiku 4.5 in Elation's electronic health record (EHR), reported that it helps "cut through the overload of EHR data." According to Anthropic's customer story, it does so by quickly summarizing focused condition management, recent visits, abnormal results and even suspected but undocumented conditions. Many clinicians use custom prompts to pull clinical events, messages, new results, incomplete care plan items, open care gaps and outside records into a single, explainable view. She could write such a prompt herself to bring those items together for her patient.